SSL certificate error guidance was added to Claude Code in version 2.1.73, released March 11, 2026. When an OAuth login or a connectivity check failed because of an SSL certificate error, Claude Code began showing actionable advice about the failure. The guidance covered corporate proxies and the `NODE_EXTRA_CA_CERTS` environment variable.